**A user stop, and what every report owes**

A user stop ends a measured latency search on a Claude API workload with nothing more billed, and the report states what stands. Some contents are required whichever way the search ended: the levers not tried, the configurations not run and the combinations not crossed, each listed with its expected size and the cost of testing it. If the baseline, the current setup, turns out to be both results, the report's finding is "no changes recommended".